Where can someone see how much an organization has consumed and spent on Claude Models on Google Cloud (Anthropic managed), the Anthropic-run Claude API reached through a Google Cloud project? To look at the numbers by hand, open the Claude Console and visit the **Usage** page or the **Cost** page. To pull them into a report or script, query the beta Usage and Cost Analytics API.